**I'm bulk-approving a backlog of connector requests and hitting 429s, even though I'm under the Admin API request limits. Is something half-applied?**

Nothing is half-applied: a `429` from Approve Connector Request means nothing changed. You can see it while staying under the general limits because approvals that enable a connector have their own rate limit for each organization, beyond the Admin API's request limits. Treat each rate-limited call to `POST /v1/organizations/connector_requests/{directory_connector_id}/approve` as not done, and send it again later. Handle `503` separately, since that status means the call may have stopped part of the way with some steps already in effect. The endpoint is part of the Connectors API, which is in beta and available only to Claude Enterprise organizations.